**Who does the retrying, my code or the API?**

*A teammate described server-side fallback as an SDK helper that resends failed calls. Is that accurate?*

No, the retry happens inside the API. When a safety classifier refuses a request, the API tries it on another model and hands you one response. Rate limit and overload errors don't trigger a fallback, so you still retry those yourself.

The feature is in beta on the Claude API and on Claude Models on Google Cloud (Anthropic managed). Send the `server-side-fallback-2026-07-01` beta with a supported model such as `claude-sonnet-5-6`, and set `fallbacks` to `"default"` or to a list of up to three entries. Batch requests and Microsoft Foundry requests can't use it: both reject the field with a 400 `invalid_request_error`.